The IAM role `roles/claude.user` goes to every identity that will call Claude Models on Google Cloud (Anthropic managed) when you migrate from Claude Models on Google Cloud (Google managed). Granting it is part of the access step. Next you install the SDK package that supplies the new client. At the end of the migration, send a test request to confirm the setup, and only then run your own code. Check the rate limits of the Anthropic managed offering before production traffic follows.